A Claude Code user who has set an LLM gateway key but finds that interactive sessions or the VS Code extension still run on their claude.ai login may have an unapproved key. This applies to credentials stored in `ANTHROPIC_API_KEY`: the saved login stays in use until the key is approved. To finish the switch, export the key together with the gateway's base URL in a shell, launch `claude` there, and accept the key at the prompt, all before sending any message.